**`display: "summarized"` and streaming on Claude Opus 5.6**

`display: "summarized"` returns summaries of the model's thinking. Claude Opus 5.5 streams each summary during the reasoning. Claude Opus 5.6 returns each summary after the reasoning ends, and the rest of the response still streams. While Claude Opus 5.6 thinks, the API sends an empty `thinking_delta` event about once a second. Streaming clients should show progress during the wait, and a client with an idle timeout should reset it on any event.